**Q: I've always assumed OTLP means gRPC unless you say otherwise. My Claude Code endpoint is `http://localhost:4317`, a gRPC collector, and I left the protocol unset. Is that fine?**

It isn't. On Claude Code v2.1.323 or later, `OTEL_EXPORTER_OTLP_PROTOCOL` defaults to `http/protobuf` whenever the endpoint is a valid `http://` or `https://` URL. Your address starts with `http://`, so it gets that default even though the collector behind it expects gRPC. Name the protocol yourself:

```bash
export OTEL_EXPORTER_OTLP_ENDPOINT=http://localhost:4317
export OTEL_EXPORTER_OTLP_PROTOCOL=grpc
```

The `http/protobuf` default requires v2.1.323 or later, so don't count on it with an older Claude Code version.